A solutions architect keeps asking how much freedom to give an agent whose every case is different. Outtake worked out an answer while building the Recon Agent, its autonomous cyber investigator. The team initially used traditional agent frameworks to automate the investigations it was standardizing. It quickly realized the agent had to write and run code, build tools on the fly, and interact with malicious domains, so it began prototyping in Claude Code. Engineering lead Jack Hayford called Claude Code “a strong initial harness for us to actually validate those assumptions.”

During that prototyping, Anthropic's July 2026 article reports, the team forged its core design principle. The agent is constrained tightly at the orchestration level, with rules like ‘always do X, Y, Z when investigating a domain’, and is left free to improvise whenever judgment is required.